`session.usage` is delivered at the session level in Claude Managed Agents: it shows up on the session stream, `GET /v1/sessions/{id}/events/stream`, and in the events list, `GET /v1/sessions/{id}/events`. The streams of child threads leave it out. The event is a snapshot of cumulative usage and tracked list cost, and when a session pauses at its budget cap it arrives immediately before `session.status_idle` with `stop_reason: budget_reached`. A client already reading the session stream therefore learns the final cost of the capped work with no further request.